Two W3C standards, Trace Context and Baggage, define the value formats to use when OpenTelemetry trace context is passed in the `_meta` field of the Model Context Protocol (MCP). Three keys hold those values: `traceparent`, `tracestate` and `baggage`. The rule applies when trace context is propagated via `_meta`, and it was set down in SEP-414, an MCP proposal dated 2025-04-25 that has Final status. That proposal is a historical record, so the current MCP specification and changelog are authoritative.